Once a laser cuts a name into a trophy, the mark is permanent. An engraving shop's agent calls a Python function that spends a while preparing the layout and then fires the machine. The function is a custom tool in a Claude Managed Agents session with async tools, where the agent keeps working during a call and writes scripts that call its tools. A script can send a custom tool's result itself if its calls can use a credential that the API accepts for that, so a call may be answered while the layout is still being prepared.

The tool code should look at `closed`, the set of call IDs that already have a result, right before the step that can't be undone:

```python
def run_custom_tool(call):
    layout = prepare_layout(call)  # your own code
    if call.id in closed:
        return "Skipped: this call already has a result."
    return engrave(layout)  # your own code
```